The `checkly` skill, included in the Checkly plugin on the Claude marketplace, is meant to be used when working with a range of monitoring check types. Those named in its description include API Checks, Browser Checks, URL Monitors, ICMP Monitors, Playwright Check Suites and Heartbeat Monitors. These six are among the cases that the skill covers rather than a complete list.